During a cleanup, an admin at a real-estate listings startup switched off a Claude Platform setting that looked unused: the Compliance API. A week later the developer who checks whether Anthropic staff viewed the startup's data can no longer read those records, and he fears a week of them is gone.

The records come from Access Transparency, which logs each such view as an `anthropic_access` event. Reading them requires the Compliance API to be on, but recording them does not. Where Access Transparency is on, Anthropic keeps recording these events while the Compliance API is off, so he can turn it back on and read the missing week.

The rest of the organization's activity is a different matter. It isn't recorded while the Compliance API is off, and it can't be recovered afterward.